Seeing `Model '<name>' is restricted by your organization's settings. Run /model to choose a different model.` in Claude Code means that a model switch was rejected and the current model remains active. The message follows a typed `/model <name>` for a model that the member's organization restricts. Running `/model` opens the picker, where restricted models are hidden. The cause is organization model restrictions, a Claude Enterprise feature needing Claude Code v2.1.187 or newer.